A history-tutoring app uses Claude with a date-lookup tool. A student asks for a very long essay, and the answer stops mid-sentence with no error thrown. The developer expected an exception and suspects a bug.

The beta tool runner in the Claude TypeScript SDK, `client.beta.messages.toolRunner`, is behaving as intended. When a turn's `stop_reason` is `max_tokens` and the turn is plain text with no tool call, the runner ends its loop and returns the truncated text as the final message. The app can detect the case inside the streaming runner's outer loop:

```typescript
const message = await messageStream.finalMessage();
const hasToolUse = message.content.some((b) => b.type === "tool_use");
if (!hasToolUse && message.stop_reason === "max_tokens") {
  console.log("\n[Answer was cut short]");
}
```

A turn that hits `max_tokens` while carrying a `tool_use` block differs. Its input may be truncated, so the loop should stop before the runner executes it.